The analysis tool, which Anthropic added to Claude.ai on October 24, 2024 so that Claude could write and run JavaScript, later got a successor. In an update dated November 5, 2025, Anthropic said the tool was being replaced by code execution capabilities, which it described as more powerful. The update's wording was: "The analysis tool is being replaced by more powerful code execution capabilities."